The developer portal at claude.ai/directory/manage is where MCP servers are submitted to the Claude Connectors Directory. An organization uses it for the final step of submission, after reviewing the submission guidelines and ensuring that its server meets the security and compatibility standards. Submitting there puts the server forward for review and possible inclusion in the directory that serves all Claude products.